**Q: We generate long reports with Claude Haiku 4.5 and want one response of about 100K tokens. Is that a setting I'm missing?**

No setting will get you there. Claude Haiku 4.5 has a maximum output of 64K tokens and a 200K-token context window. It is the previous-generation Haiku and Anthropic still serves it, so your integration keeps working within those limits. Its reasoning control is also the older style: manual extended thinking, where you set a thinking budget yourself with `budget_tokens`. It has no `effort` parameter.

A 100K-token response needs a model with a higher output cap. The successor, Claude Haiku 5.5, allows 128K output tokens and a 1M context window. Remove `budget_tokens` if you move, because Claude Haiku 5.5 returns a 400 for it.